The privacy-legal cold-start-interview skill, in the anthropics/claude-for-legal repository, gives a reason for taking setup seriously: every command in the plugin reads the configuration that the interview writes. By the skill's account, a generic configuration produces generic output. That means a default position on data processing agreements (DPAs), a default format for privacy impact assessments (PIAs), a default workflow for data subject access requests (DSARs), and a review that handles a B2B processor agreement the same way as a consumer-controller one.